The manual control kind in claude.ai Security posture covers recommended settings or practices that Anthropic cannot read, for example because the setting lives in another vendor's console. `oauth_conditional_access` is one of them. A person decides its result through an attestation, a recorded statement of how the organization stands on the control. Whenever no attestation is in effect, the control's result is `not_attested`.